**Q: Does every leftover failure in a stalled Claude eval loop have to get a category? I have a handful that I'd file under "structural" only because it's the closest.**

A: Leave them unfiled. The Claude API eval hill-climbing workflow (`/claude-api hillclimb`) sorts remaining failures into five root-cause buckets: artifact gap, grader disagreement, harness/infra, structural and variance. A failure that matches none of them carries its own information: the artifact you're tuning, meaning the content edited each round, may not be the bottleneck for that slice of cases. The workflow's response is to offer a change of target instead of forcing the failure into a bucket. Each bucket comes with a specific remedy, so labeling these cases structural would send you off to reorganize files without evidence that their structure is the cause.